A token was copied from a web page into a Kubernetes Secret late in the evening, and the developer at a film post-production studio wonders whether it survived intact. The token is the connect token of the studio's Claude Enterprise MCP tunnel, which will carry Claude's calls to a render-queue server.

The tunnel client's log gives the answer. Search it on the gateway pods:

```bash
kubectl -n mcp-tunnel logs -l app.kubernetes.io/component=gateway -c tunnel-client --prefix --tail=-1 |
  grep -E "relay authenticated|at capacity"
```

A `relay authenticated` line shows that Anthropic accepted the connect token. Those lines should list your route names, so the developer checks that the render-queue route is among them. The pattern also catches `at capacity`, and no such line should appear. If the output differs, look up the case in the steps for checking an MCP tunnel. This search doesn't prove that the domain and certificate are correct, because only a tool call through a connector does that.